**The core rule of "Absent is not zero"**

"Absent is not zero, and stale is not current," the shared guidance of Anthropic's Claude for Manufacturing plugin, has one central rule for the plugin's skills: "Before reporting any figure, ask what would make it look like this if the plant were fine, and what would make it look like this if the data were broken. If you cannot tell the two apart, say so instead of picking one."